Group mappings can be enabled alongside either automated provisioning method for Claude organizations with single sign-on: just-in-time (JIT) provisioning or SCIM, which is Enterprise only. They provision users directly to a specific role and seat tier. Seats still have to exist first. An Owner or Primary Owner must ensure seats are available before new users can be provisioned, and Anthropic recommends monitoring seat usage and adding seats proactively so the team's access is uninterrupted.